Whether Claude on Amazon Bedrock answers directly or requests a tool, its complete response enters the history first, because the loop appends it ahead of the stop reason check. Output from any tools that then run travels back from the application's side of the conversation. In Python, the developer's helper `add_assistant_message` records all of Claude's parts and `add_user_message` carries the tool results:

```python
add_assistant_message(messages, result["parts"])    # before checking result["stop_reason"]
add_user_message(messages, tool_result_parts)       # only after a "tool_use" stop
```